After adding her newsroom's proxy key to the VS Code extension, data journalist Sofia noticed that Claude Code was still using her claude.ai account.

Her LLM gateway credential is in `ANTHROPIC_API_KEY`, and for someone also signed in to claude.ai that variable needs an approval. Before sending a message, Sofia sets the key and the base URL in her shell, runs `claude`, and approves the key when asked:

```bash
export ANTHROPIC_BASE_URL=https://llm-gateway.example.com
export ANTHROPIC_API_KEY=sk-gateway-key
claude
```

Until she approves it, interactive Claude Code sessions and the VS Code extension keep using her claude.ai login. Afterward, `/status` confirms which credential source is active. A credential in `ANTHROPIC_AUTH_TOKEN` would have replaced the login right away.